A fault in a Zoom integration could sit in auth, in an API request, in a webhook, in SDK init, in media/session behavior, or in MCP transport. Working out which of those six layers is the failing one is the task that the partner-built Zoom plugin gives Claude first when debugging. The instruction is step 1 of the five-step workflow in the plugin's `/debug-zoom` skill, found in the anthropics/knowledge-work-plugins repository.